**Where should I create a key that reads the Activity Feed for every linked org?**

*Does the place I create it even matter?*

It does: create it at admin.claude.com. A Claude Enterprise organization normally belongs to a parent organization, which can hold several linked organizations. On a new Enterprise Admin API key, Compliance API scopes such as `read:compliance_activities` (the scope that reads the Activity Feed) reach all of those linked organizations only if the key is created at admin.claude.com.

An organization owner can select Compliance API scopes only on a key for their own organization, so a key with wider reach is a request for the primary owner. These scopes also work only while the Compliance API is on.